Having fallback in place doesn't mean every request declined by a Claude API safety classifier is tried on another model. Some requests come back refused with no fallback attempt at all, so code should still check whether `stop_reason` is `refusal` before reading content. This can happen, in certain cases, when the request includes a schema, as it does with structured outputs or strict tool use.